**Changing the tool call time limit for a single MCP server in Claude Desktop**

One MCP server sometimes needs more or less time per tool call than `mcpToolTimeoutSec` gives it. In third-party Claude Desktop deployments, v4.29.0 (2026-10-27) made it possible to give that server its own limit, anywhere from 5 seconds to 3,600 seconds. The key is `toolTimeoutSec`, placed on the server's local or remote `managedMcpServers` entry, and it replaces `mcpToolTimeoutSec` for that one server only.